An opportunity name alone may not identify a deal, since many records can be called "Expansion" or "Renewal". Counting the opportunities with a given name comes before any contact lookup for that reason. A count above one leaves Claude two options: narrow the filter with the Account group and its domain, or have the user pick. This check belongs to path B, the spot check for 10 or fewer named opportunities in the roi-attribution skill of the partner-built Common Room plugin.